The `/code-review` command in Anthropic's Code Review Plugin does not review every pull request it is run on. It automatically skips pull requests that are closed, in draft, trivial (including trivial automated ones) or already reviewed. Even when a review does run, the command skips its output if no high-confidence issues are found, meaning no issue reached the plugin's confidence threshold of 80 on its 0-100 scale.